A library-catalog helper supports just five browser operations in its first release. When Claude asks for one that it lacks, the code silently skips the request, and the following API call is rejected.

The browser use tool (`browser_toolset_20260801`) on the Claude API gives Claude 27 member tools, or individual browser operations, by default, and every call needs an answer. If Claude names a member that the application does not implement, or one that the developer disabled, the application answers that block with an error result instead of dropping it.

In Python, the dispatcher can end with this line, where `name` is the member that was called:

```python
raise ValueError(f"Unknown or unimplemented member: {name}")
```

The calling loop catches the exception and builds a `tool_result` with the block's `tool_use_id`, `"toolset_name": "browser"`, the error text as `content`, and `is_error: true`.